Code that runs on more than one Claude model, or on more than one surface, cannot assume a single default reaction to an edited history under preserved thinking, because defaults vary along both lines. A production harness (the code that builds the requests) therefore states the reaction it wants and then keeps watch over the results: the mismatch entries, or the 400s from the prefix check, which tests whether history ahead of a `thinking` block is intact. The field that carries this choice is `prefix_mismatch_behavior`.